**Long data-export job, Claude async tools, sample Python loop. Where do I hook in partial output?**

Partial output from a call that is still running is a progress update, and adding it means editing two functions of the loop based on the tutorial "Build an async tool loop".

The first is `take_finished`, which waits for results and collects them. As written, it deals only with calls that have finished, so output from a job in progress never gets picked up. Extend it to handle new output from running calls and to collect that output.

The second is `add_results`, which puts results into `messages` for the next Claude Messages API request. It needs changes too, because it has to distinguish a call's first running result from a progress update.